A `503` with no `retry-after` header came back while a furniture-assembly instruction writer was renewing a manufacturer's Claude tokens. The developer's instinct was that a server error means nothing happened.

In Linked billing (Claude Platform OAuth, in beta), a `5xx` can follow a refresh that took effect, in which case the refresh token you sent is already replaced. Anthropic's Python refresh sample tests for this:

```python
def is_lost(response: httpx2.Response) -> bool:
    if response.status_code < 500:
        return False
    refused = (
        response.status_code == 503
        and error_body(response).get("type") == "error"
        and "retry-after" in response.headers
    )
    return not refused
```

`error_body()` returns the parsed JSON object, or `{}`. Only a `503` with both marks is a clean refusal; every other `5xx` returns True, including this one. A lost response, like a transport error after the request went out, gets one immediate resend of the same request if the 4-second deadline hasn't passed. Past that deadline, the connection stays on hold.